# How to map a directory group to a seat tier in Claude for Government

These steps are for organization owners. A seat tier is the named access level that sets a user's Claude models and usage limits.

**1. Find the tab.** Open the organization admin portal and look for **Group mappings** in the navigation. It appears only when automatic directory provisioning has been set up for your tenant. A missing tab means your tenant administrator has not connected a directory.

**2. Confirm that groups are listed.** If none have appeared at all, ask your tenant administrator to assign groups to the Claude for Government application in your identity provider and run a provisioning sync first.

**3. Check whether the tier has a seat limit.** Mapping a group to such a tier can push other people off it. At a reconciliation, the pass that applies directory data to your user list, provisioned users on that tier who belong to no mapped group can be moved to another tier that comes before theirs. The tier marked **New members start here** is the exception: those users stay on it.

**4. Add the mapping.** Choose a group and a tier, then click **Add**. The group's members move to that tier, including users who already had accounts.

**5. To switch tiers later, remove and re-add.** A group can be mapped to at most one tier. Click **Remove** on the existing mapping and add a new one.

Removing a mapping does not take the tier away. Someone whose group's mapping is removed, or who leaves a mapped group, keeps the tier with its models and spend limits until another mapping or an owner moves them. On a tier with a seat limit, a reconciliation can move them as well.